Asking mid-conversation whether a real person is on the other end, and saying "thank you" when the exchange finishes, are behaviors that Anthropic's case study of ASAPP reports among customers using automated service. The study attributes them to the quality of the interaction. These customers are talking to GenerativeAgent, the customer service product that ASAPP runs on Claude.